Reconciling QuickBooks accounts against bank statements, pulling profit and loss or cash flow, sorting transactions into categories, and matching transactions to invoices and bills are all tasks a person can carry out from within Claude. According to Anthropic's Claude changelog, the tool that makes them possible is the plugin called Intuit QuickBooks in Claude.